An old checkpoint saved from the beta Access Transparency transparency log may bear the signature of a key that no longer signs. You can still look that key up, along with the dates it was in service, because Anthropic does not delete keys on retirement from the list it publishes outside the Compliance API. That list is the published key fingerprints table, and retired signing keys remain in it.